A workload that consumes one million input tokens and generates one million output tokens costs $24 at the base rates of Claude Opus 5.5: $4 for the input plus $20 for the output. Halving both parts brings the same workload to $12. The route to that lower price on Claude Platform is the Batch API, which discounts Claude Opus 5.5 input and output by 50%.